Picture a Claude Enterprise parent organization holding three linked organizations, with the primary owner creating a fresh security audit key in one of them. That key reads from the organization where it was made and leaves the other two unreached. This single-organization limit applies to any new Enterprise Admin API key that holds the audit scope, `read:org_audit`.